**We plan to push our Claude apps gateway login settings to every machine, CI runners included, so the pipelines go through the gateway with an API key. Any problem?**

Yes, those jobs would fail. On a machine whose managed settings set `forceLoginMethod` and `forceLoginGatewayUrl`, a Claude Code session that authenticates with `ANTHROPIC_API_KEY`, `ANTHROPIC_AUTH_TOKEN`, or `apiKeyHelper` exits at startup. Deploy those two login keys to developer machines and keep them off CI runners.

Gateway sign-in doesn't suit pipelines either, since it runs a browser device flow that a developer has to approve. Configure CI jobs against your model provider directly.